**A repository preview disappears from a Claude project**

Your conversation history is still there, but the preview of a GitHub repository is gone from a Claude project and its contents can't be viewed. That is what happens after you lose access to the repository, and it applies to the projects where the repository had been added. This is how the GitHub integration, Claude's feature for reading repository files, handles lost access.